**Q: Our platform sometimes takes several minutes to find capacity for a new runner. How do I tell the Claude Code self-hosted orchestrator to be patient?**

Raise `--expected-spawn-seconds <sec>`, which defaults to `120`. Set it to your expected p99 time from the orchestrator receiving a spawn request to the new runner registering, and include any wait for platform capacity in that figure. The server accepts 10 to 3600.

The orchestrator sends this value on every poll, and it serves as the server-side lease on the request. If the lease elapses before any runner registers, the session is offered again under a fresh order ID. When you run several orchestrator replicas, give them all the same value. Self-hosted environments are a public beta on Team and Enterprise plans.